A product manager has finished connecting her AI assistant to the company chat and is now looking at an empty prompt. She is unsure whether she has to learn special commands.

Once the Slack plugin for Cursor IDE or Claude Code is configured, she can use natural language. The plugin's README offers five example requests:

- To search messages: "Search for messages about the product launch in the last week"
- To send a message: "Send a message to #general channel saying the deployment is complete"
- To find a user: "Who is the user with email john@example.com?"
- To access a thread: "Show me the conversation thread from that message"
- To create a canvas, a formatted document in Slack: "Create a canvas document with our meeting notes"

The requests are ordinary sentences, and together they touch search, messaging, user lookup and canvases.